Sending and deleting chat messages in a Zoom Video SDK for Windows session takes four calls. A message for everyone goes out through `sendChatToAll(message)`; a private message to one participant uses `sendChatToUser(user, message)`. For removal, an app can check permission with `canChatMessageBeDeleted(msgId)`, which yields a `bool`, and remove the message with `deleteChatMessage(msgId)`. All four belong to `IZoomVideoSDKChatHelper`, as documented in the Windows API reference of the Zoom plugin.